Curiosity is the risk in this case. A customer-support software company has one Anthropic organization serving its customers and a second for its own employees. It offers Enterprise Frontier Safeguards (EFS) to those customers. A new platform engineer, usually signed in to the employee organization, wants to look around the site where cloud accounts are connected before any real work starts.

She should hold off. If you offer EFS to your customers, don't open Anthropic's Verification Portal from your internal organization yet, and don't switch to that organization inside the portal. Until the internal organization is linked to the one that serves customers, either action can block the link. Even a quick look counts as opening the portal. The procedure titled "Get Enterprise Frontier Safeguards for your internal organization" gives the order to follow.